**Q: I'm inheriting a client's Facebook Ads account next week and want to know what shape it's in. Which part of the PaidSync plugin fits, and what does it look at?**

Use `meta-ads-audit`. Taking over a Meta account is one of the stated uses of this skill in the PaidSync plugin for Claude, along with a Meta or Facebook Ads audit and a health check. Its checks include the account's status, the pixel compared against reported results, and attribution windows. It also looks at structure, delivery and placements. Claude reaches the Meta account through the PaidSync connector that the plugin brings, and the plugin instructs Claude to change an account only after you say yes.